# Decision guide: who acts after a Claude Code error message?

After Claude Code blocks or flags an action, the next step may be a retry, a different approach from Claude, a closer reading of the message, or a manual change. Match the text you see to one of these four routes.

**Have Claude repeat the action.** Choose this for `Sandbox prompt closed`, which relates to the sandbox that restricts commands. Asking Claude to attempt the blocked action again is the whole fix.

**Have Claude change something first.** Two messages call for this route:

- For `a thread ID in this reply belongs to another repository's pull request`, the ID in the reply is the problem. Claude should look up the review thread's ID again.
- For `Windows PowerShell 5.1 ignores -Include and -Exclude in Get-ChildItem -LiteralPath`, those two options are ignored in that combination on that PowerShell version. Claude should do the filtering with `Where-Object`.

**Read on before deciding.** `Claude Code did not run this command` is followed by a colon and a reason. The reason tells you what went wrong, and it may name a fix. Follow that fix if there is one.

**Do it yourself.** A message containing `does not let a cloud session write into a folder that Windows or PowerShell runs code from` leaves the change to you. The message identifies a computer, and you make the edit on that machine by hand.